**Q: I've tried a lot of cases, and I'd expect the stage of the case to change how a chart is presented, not what's in it. Does `/claim-chart` treat it that way?**

It does. In the claude-for-legal `/claim-chart` skill, phase (pre-filing, pleadings, discovery, MSJ or summary judgment, trial prep, post-trial) changes only the framing of the output, and the chart stays the same. Phase is one of four intake items common to patent and civil modes. The others are side, jurisdiction or forum, and any existing chart to load when `--review` is used. Side means asserting or defending: it flips the burden in civil mode and flips the infringement/invalidity framing in patent mode.